**I'm trying to give one person my new custom role, but I can't find a way to attach it to their account. What am I missing?**

Custom roles on Claude Enterprise plans go to groups, never directly to individual members. The person gets the role by belonging to a group that has it. There are two places to make the assignment. In Organization settings > Roles, click the role, pick one or more groups in the groups selector, and click "Save role." Alternatively, assign the custom role while creating or editing a group in Organization settings > Groups. The member's own role must also be set to "Custom," or the custom role has no effect on them.